**Worked example: from setup to a first report with the Metricool plugin for Claude**

Suppose a user has added the Metricool Social Media Management plugin to Claude and wants to set it up and then see how a brand's social accounts have performed. The plugin's skills work through the Metricool connector and the user's Metricool sign-in, so both are involved in each step below.

**Step 1: set up.** The metricool-get-started skill exists to set up Metricool and bring the user to a first result. It checks the connection and shows the brands and networks that are connected. Should one of the user's networks be missing or need reconnecting, the skill can connect or reconnect it.

**Step 2: settle the brand and post.** If the user's request could refer to more than one brand, metricool-get-started resolves which brand is meant. The same skill schedules a first post.

**Step 3: read the results.** To learn how the accounts are doing in Metricool, the user turns to metricool-insights. That skill covers every connected network and looks back over the last 30 days. Its report begins with the whole brand at a glance. It also singles out two items: the best post, and the one thing that the user should fix first.